An account manager at a software agency wants a column showing what Anthropic has done about each case of flagged messages. His colleague saved that information once, on the day each case arrived, and treats it as the present state.

Cases returned by List Review Cases (`GET /v1/compliance/review/cases`, beta, Claude API) include `enforcement_actions`, an array of the actions Anthropic recorded, oldest first. There are three types:

- `refusal`: at least one listed message ended in a refusal.
- `warning_letter`: Anthropic emailed the organization a warning.
- `organization_banned`: Anthropic suspended the whole organization.

```json
"enforcement_actions": [
  { "type": "refusal" }
]
```

The saved copy can go stale, because Anthropic can add actions after sending the case, so the column should be refreshed from later reads. An action also stays in the list even if Anthropic lifts it, so an `organization_banned` entry doesn't prove that the suspension is still in force.